Neither `https://github.com/org/repo` nor `/workspace/repo` tells the Go SDK which mounted repository to update in a Claude Managed Agents session. The update call works from an ID assigned to the resource, so a program looks that ID up first by listing the session's resources. Index `0` of the returned `Data` gives the first one. The lookup is `client.Beta.Sessions.Resources.List` (beta), called with the session ID and an empty params struct.

```go
listed, err := client.Beta.Sessions.Resources.List(ctx, session.ID, anthropic.BetaSessionResourceListParams{})
if err != nil {
    panic(err)
}
_, err = client.Beta.Sessions.Resources.Update(ctx, listed.Data[0].ID, anthropic.BetaSessionResourceUpdateParams{
    SessionID:          session.ID,
    AuthorizationToken: "ghp_your_new_github_token",
})
```